**Porting a Managed Agents setup script to Ruby, and I wrote `system:` for the prompt. A reviewer flagged it. What should agent creation look like?**

Your reviewer is right. In the Ruby SDK the keyword is `system_:`, with a trailing underscore that keeps it from shadowing `Kernel#system`. Claude Managed Agents are created through the beta namespace:

```ruby
agent = client.beta.agents.create(
  name: "Coding Assistant",
  model: :"claude-opus-5-6",
  system_: "You are a helpful coding assistant.",
  tools: [{
    type: "agent_toolset_20260401",
    default_config: {permission_policy: {type: "auto"}},
    configs: [
      {name: "web_fetch", enabled: false},
      {name: "web_search", enabled: false}
    ]
  }]
)
```

Note that the model name is written as a Symbol. What comes back is a reusable, versioned agent with `agent.id` and `agent.version`. Store the ID and run this call during setup, not on every request.